Last night a dog-training advice app on `claude-haiku-5-5` got a script that fixed typos in stored chat messages. Owners' ongoing chats then failed on the Claude API with "bound to a different conversation", and the developer kept them alive with `"drop_block"`. Backups of the original text exist.

Because the change is recent, undoing it is an option. Preserved thinking validates each thinking block against the content before it, so putting the original text back makes the thinking from before the script valid again.

There is a catch. Thinking that Claude produced since the script ran is bound to the corrected text, and it fails after the restore. The developer either removes those newer blocks or keeps setting `thinking.block_binding.prefix_mismatch_behavior` to `"drop_block"` with the beta header `anthropic-beta: thinking-binding-controls-2026-08-01` on every request. Continuing to drop can cost more and affect quality and latency.